**Q: A colleague told me workflow runs in Claude Managed Agents are generally available and only work on the direct Claude API. Our team is on AWS. Is that right?**

Neither part is correct. Workflow runs, which are executions of programs that an agent writes to run many agents and combine their results, are still in beta. The beta header for them is `managed-agents-2026-04-01`.

They are also offered on more than one platform. Beta support covers three:

- Claude API
- Claude Platform on AWS
- Claude Models on Google Cloud (Anthropic managed)

Your team can therefore use workflow runs through Claude Platform on AWS, where the status is beta just as it is on the Claude API and on the Anthropic-managed Google Cloud offering.